**Q: Which settings should I audit when Claude Code reports `MCP server <name> is blocked by enterprise managed policy`?**

Four settings can produce that message when you reconnect or re-enable a server in `/mcp`:

- `deniedMcpServers`, when an entry matches the server. This includes entries in `~/.claude/settings.json` or the project's `.claude/settings.json`.
- `allowedMcpServers`, when the server doesn't match the list.
- `strictPluginOnlyCustomization` with `mcp` locked, which blocks servers configured in `~/.claude.json` and `.mcp.json`.
- `disableClaudeAiConnectors`, when the server is a claude.ai connector.

Any one of them is enough to block the connection. Look through your own user and project settings first, and if none of them accounts for the block, ask your administrator which managed setting does.